CPU goes in as a request and memory goes in as a limit when you prepare a Kubernetes deployment of self-hosted Claude Managed Agents for large workflow runs. Such runs come from dynamic workflows, a beta feature, and justify 4 vCPUs and 8 GiB per server (1 GiB more with the Files API) once they often near the default 128 workflow agents at a time. The full paths of the two keys in the server values file are:

```text
server.resources.requests.cpu
server.resources.limits.memory
```

Both sit under the same parent block, `server.resources`.